**The portfolio-monitoring skill in Claude for Financial Services**

Anthropic's GitHub repository anthropics/financial-services holds reference agents, skills and data connectors for financial-services work. One of its agent plugins, valuation-reviewer, includes a skill named portfolio-monitoring. The skill is a written set of instructions, kept in a `SKILL.md` file, for tracking and analyzing how a portfolio company performs against its plan. It takes in monthly or quarterly financial packages, extracts key performance indicators (KPIs), flags variances to budget and produces summary dashboards.

Three situations call for the skill: reviewing a portfolio company's financials, preparing board materials and monitoring covenant compliance, meaning whether the company is keeping to the terms of its credit agreement. Its description lists the phrases that trigger it: "review portfolio company", "monthly financials", "how is [company] performing", "covenant check" and "portfolio update".

The work proceeds in four steps. The first is ingesting the financial package. The second is KPI extraction and variance analysis, a variance being the gap between an actual figure and the budgeted one. The third step flags problems and summarizes the results, and the fourth is trend analysis.

The skill also sets a standard for the finished product: "Output should be board-ready — concise, factual, no fluff". The repository's README adds a limit that covers all of its contents. Its agents draft analyst work product for review by a qualified professional, every output is staged for human sign-off, and nothing in the repository constitutes investment, legal, tax or accounting advice.